A new hire asks Lena, the platform architect, a simple question: "When I type a prompt in Claude Code here, does Anthropic process it?" The company runs its own server between laptops and the model, so Lena's first instinct is to say no.

With Claude apps gateway, the answer depends on configuration. Inference data, meaning prompts and completions, travels from the Claude Code CLI through the gateway to your upstream, the provider that serves the model requests. Whether it reaches Anthropic depends on which upstreams are configured. Anthropic processes requests sent to:

- the Claude API
- Claude Platform on AWS
- Claude Models on Google Cloud (Anthropic managed)
- Microsoft Foundry

Lena should compare her configured upstreams with that list. If she uses Google Cloud's Agent Platform, some Claude models there also require turning on sharing prompts and responses with Anthropic.